**Self-check: true or false on reads, secrets and managed policies**

Decide each statement about AWS IAM on Claude Platform on AWS before reading the answer. All actions use the `aws-external-anthropic` prefix.

**1. Vault credentials have a dedicated read action.**
False. Credentials have no actions of their own. `GetVault` authorizes `GET /v1/vaults/{id}/credentials` and `GET /v1/vaults/{id}/credentials/{id}`, and `UpdateVault` authorizes creating, updating, archiving and deleting a credential.

**2. A principal with `GetVault` can copy a credential's secret.**
False. Secret fields are write-only, and `GetVault` never returns them.

**3. `GetWebhook` is a way to look up a forgotten signing secret.**
False. The response carries webhook metadata only, since the signing secret is write-only.

**4. `GetMemoryStore` reaches the memories themselves.**
True. Besides `GET /v1/memory_stores/{id}`, it authorizes the store's `/memories` and `/memories/{id}` routes and its version history at `/memory_versions` and `/memory_versions/{id}`.

**5. `AnthropicReadOnlyAccess` is the only managed policy that opens memory store contents.**
False. The `Get*` wildcards in `AnthropicInferenceAccess` and `AnthropicLimitedAccess` include `GetMemoryStore` too.

**6. `AnthropicSelfHostedEnvironmentAccess` includes an action that can write.**
True. It includes `ProcessEnvironmentWork`, which lets a self-hosted sandbox worker poll for environment work items, acknowledge them, heartbeat, stop them and post results.

**7. Any principal that touches environments may reasonably hold `ProcessEnvironmentWork`.**
False. Grant it only to principals that run self-hosted environment workers.